A fundraiser at an animal shelter is about to tell the board that the donation page has a high conversion rate. Before he does, a volunteer asks what the rate is divided by and whether repeat donors clicking twice inflate it. He doesn't know. The ga4-key-event-rate-contract skill in GA4 Skills by Automations.app, an independent read-only plugin for Google Analytics 4 (GA4) in Claude, covers these questions. Automations.app states that it reviews GA4 key-event rate calculations, named key-event metrics, repeat events, denominators, and compatible funnel/conversion reporting, and that it does so without overclaiming conversion rates. The volunteer's two doubts correspond to denominators and repeat events, both named in that description, so the fundraiser can have the figure reviewed before presenting it.